Saved logins in Claude send your password to the site's sign-in page, not into your chat, and a login is filled in only on the exact site you saved it for. Password fields are hidden from Claude, but Claude may see the password if the site shows it on the page. After sign-in, Claude can see and use what's on the site. Saved logins are in beta and rolling out gradually on Pro, Max, and Ultra plans in the US.